An analyst who wants a refreshed Excel model back has to supply the existing model first, since that deliverable is conditional on the user providing it. Two other deliverables are listed without that condition: a summary of estimate changes in either markdown or Word, and an updated price target derivation. Together these three items are the outputs defined by model-update, a skill for updating financial models in Anthropic's GitHub repository anthropics/financial-services.